Two developers at a design studio disagree. Marco is starting a brand-new Model Context Protocol (MCP) server and found a feature in the specification that would save him a day's work, but it carries a warning label. Lena runs an older server that already depends on the same feature, and she worries it is no longer part of the protocol.

The label is the Deprecated state. In the MCP specification, a Deprecated feature is still part of the specification, but it is scheduled for removal. The rule differs for each of them. New implementations SHOULD NOT adopt a Deprecated feature, so Marco should build on its listed migration path from the start. Existing implementations SHOULD migrate before the feature's earliest removal, so Lena's server uses something that remains specified, and her job is to schedule the move ahead of that point.